An observability engineer has given his Claude for Government administrator a set of header values to send with telemetry. Once the administrator saves them, the values no longer show on screen, and she assumes that a setting she cannot read back is also one that she cannot make mandatory. She starts drafting an email asking other admins to leave it alone.

The email is unnecessary. Claude for Government release 2026.09.16.1 added the option to enforce, from the Admin Console, settings whose values are hidden after saving. Telemetry headers is one example of such a setting.

She can open the Admin Console, go to Telemetry headers, and use the option to enforce it, even though the saved value stays hidden.